Some Idira Secure Workload Access SPIFFE IDs carry a pod or container name partway through, with more segments after it. A Workload Identity Federation rule for the Claude API handles such an ID in two parts. The wildcard `*` goes into `subject_prefix` where the name appears, which lets in any workload whose ID begins with the preceding text. The remainder of the ID is then checked by adding a `condition` to the rule.